Every time new documents arrive in a construction dispute, paralegal Aiko reopens her timeline spreadsheet, types in the dates by hand and hunts for the same meeting entered twice from two different emails. The attorneys then ask her which of the three hundred rows matter.

Aiko needs the /chronology skill, part of the Litigation Legal plugin for Claude Cowork. It builds a chronology, or updates an existing one, from declared document sources and uploads. Dated events are extracted, de-duplicated and tagged by significance according to the matter theory, which covers her typing, her duplicate hunting and the attorneys' question. She adds the plugin, declares the document sources or uploads the files, and runs /chronology, then runs it again to update the timeline when more documents come in. An admin who manages plugins may need to make it available first.